# Reference: Intune error codes and escalation for Claude for Intune sign-outs

Claude for Intune, the Intune-managed version of Claude for iOS for Enterprise plan organizations, can sign employees out right after they sign in. Anthropic support can look up the cause and may refer to it by its Intune error code.

| Code | Cause | What the admin does |
|---|---|---|
| 225 | No policy | Confirm that an iOS/iPadOS app-protection policy includes the custom app `com.anthropic.claudeforintune`, is assigned to a user group containing the employee, applies to all device types, and has no excluded group or assignment filter that omits the employee. Allow about 30 minutes after the last change. |
| 203 | Consent | Have a Microsoft Entra admin grant admin consent for the app. Employees then delete Claude for Intune, reinstall it and sign in again. |
| 200 | No license | Make sure the employee has a Microsoft Intune license. |

A missing policy is the usual cause, and missing consent is seen less often.

The network deserves its own check when the sign-outs occur only on the company network or VPN. In that situation, verify two things: that Microsoft Intune's endpoints are allowed, and that their TLS traffic isn't being inspected.

Contact Anthropic support when employees are still signed out after these checks. Include three details in the request:

- the employee's email address
- the time the employee tried to sign in, with the time zone
- the app version